**How to Recover a Live-Preview UI After a Dropped Connection (Python, Claude Managed Agents)**

Live previews in Claude Managed Agents (beta) stream partial assistant text as `event_delta` events ahead of the complete, buffered `agent.message`. When the connection drops mid-response, the two kinds of event recover differently.

**1. Accept that missed deltas are gone.** There is no way to request them again. Deltas reach only the opted-in connection during the time it stays open, and this holds equally for the session-level stream and for each thread stream.

**2. Reopen the stream first, opting in again.** The `event_deltas` setting is per connection. If a model request was already running when the new connection opened, expect no deltas for that event.

**3. Fetch history and deduplicate.** This is the consolidation pattern. The history fetch returns buffered events emitted during the gap.

```python
stream = client.beta.sessions.events.stream(
    session_id=session.id,
    event_deltas=["agent.message"],
)
history = client.beta.sessions.events.list(session_id=session.id)

seen = set()
recovered = []
for ev in history:
    if not ev.processed_at:
        continue  # still queued: the stream sends it once it's processed
    seen.add(ev.id)
    recovered.append(ev)
```

Render the recovered events, then read the stream and skip buffered events whose `id` is already in `seen`. Handle `event_start` and `event_delta` separately, because they have no `id` of their own.

The list call is needed because `GET /v1/sessions/{id}/events` is the paginated record of the whole session, while the stream holds only live events from the moment it connected.

**4. Replace the partial text.** Whatever the old connection accumulated is provisional. Even without a drop, the server may shed deltas under load and leave a preview short. Match the buffered `agent.message` by `id`, discard the preview, and show the message's complete content.